Whether a Zoom cloud recording is paused or ended, the same Zoom WebSocket event is triggered, according to the Zoom plugin's event reference in Anthropic's knowledge-work-plugins repository. Its sample places `recording_start` and `recording_end` in `payload.object`, together with `id` and `uuid`. The event that signals cloud recording has stopped is `recording.stopped`.

```json
"object": {
  "id": 1234567890,
  "uuid": "abcdefgh-1234-5678-abcd-1234567890ab",
  "recording_start": "2024-01-25T10:01:00Z",
  "recording_end": "2024-01-25T11:00:00Z"
}
```